**Onboarding script creates a vault and an agent for each of 400 teams in one burst. I read the limit is 600 a minute, but would that apply here?**

No, 600 is the wrong figure for this job. Claude Managed Agents (beta) splits Agents, Sessions and Vaults traffic into two groups, each limited per organization:

- Create operations: 300 requests per minute.
- All other operations: 600 requests per minute.

Your script makes 800 create calls, so it falls under the lower cap, which is half the other one. Spread the work over about three minutes or more, and leave room for any session creation happening elsewhere in the organization. Going over returns `429` with a `rate_limit_error` and a `retry-after` header.